Mornings, a school district's lunch-menu writer works for the elementary schools; afternoons, for the high schools, each with its own Claude workspace. The developer's plan was to fetch one short-lived token at dawn and flip an environment variable at noon.

That plan does not match how Workload Identity Federation (WIF) scopes tokens. WIF exchanges an identity provider's JWT for an Anthropic access token, and the exchange scopes that token to the workspace named in `ANTHROPIC_WORKSPACE_ID`. Editing the variable afterwards does not move the morning token, because switching workspaces requires a new exchange.

The afternoon run therefore sets the high-school workspace first and lets the Anthropic SDK perform a fresh exchange:

```bash
export ANTHROPIC_WORKSPACE_ID="wrkspc_..."   # high-school workspace
```

Because the district's federation rule is enabled for more than one workspace, the variable is required for both runs.